Someone tidying up the setup behind a garden-center plant-care chatbot wants two things: to relabel the area where everything currently lives as "live shop," and to retire an old sandbox left over from a spring promotion. The chatbot runs on Claude Models on Google Cloud (Anthropic managed), the Claude API run by Anthropic and reached through a Google Cloud project.

Those areas are workspaces, the containers that hold resources such as files and batches. Setup creates the Anthropic organization with a single one, called the Default Workspace. Any others are created in the Claude Console under **Settings > Workspaces**, and that page also renames and archives them. The Default Workspace is the exception: it can be neither renamed nor archived. So the sandbox can be archived there, while "live shop" has to be a newly created workspace. Among the predefined IAM roles, only `roles/claude.admin` on the project opens the Claude Console.